Organization admins can switch off URL sources in the Console, which stops Claude Messages API requests from supplying images or documents by URL. A request that points to such media by URL afterward is refused with HTTP 403 and the code `organization_media_urls_disabled`. A different code, `organization_url_fetch_disabled` (HTTP 400), covers the case where Anthropic, not an admin, has turned off URL image and document sources, the `web_fetch` tool and `mcp_servers` for the organization.